`usage.iterations` is where the summarization call made by Claude API compaction shows up. Compaction is the server-side edit that summarizes a conversation and continues from the summary, and producing that summary takes a call that is billed like any other request. When working out whether compaction saves money in a session, include the usage reported under `usage.iterations` in the total.